**To test a new write key for the Claude Enterprise Plugins API, I plan to "change" a plugin to the version it already serves. Harmless, right?**

It isn't, so pick another test. `POST /v1/organizations/plugins/{plugin_id}` has an effect even when `served_version_id` names the current version.

On an unpinned plugin, the request pins it. From then on, new uploads stop being served automatically, and the plugin cannot be unpinned through the API or in claude.ai.

On a plugin that is already pinned, with no version waiting to be served, the request looks silent: no field changes, no event is recorded, and the version's content scan is not checked. It still sets the pin through the API, which no field displays. After that, saves in claude.ai stop changing the served version until someone chooses a version there or a publish into the plugin goes through.